# How to connect Claude Code tool events to trace spans

Claude Code exports OpenTelemetry events (log records) and, as a beta feature, distributed traces made of spans. This procedure links the two signals for a tool call.

**1. Turn on events and traces.** Tracing is off by default and needs both enabling variables plus an exporter.

```bash
export CLAUDE_CODE_ENABLE_TELEMETRY=1
export CLAUDE_CODE_ENHANCED_TELEMETRY_BETA=1
export OTEL_LOGS_EXPORTER=otlp
export OTEL_TRACES_EXPORTER=otlp
export OTEL_EXPORTER_OTLP_PROTOCOL=grpc
export OTEL_EXPORTER_OTLP_ENDPOINT=http://localhost:4317
claude
```

**2. Pick out the tool spans.** Each span has the standard telemetry attributes and a `span.type` attribute that matches its name, so you can select the `claude_code.tool` spans by type.

**3. Join on `tool_use_id`.** This attribute is the key that matches a `tool_decision` or `tool_result` event to its `claude_code.tool` span.

**4. Read `span_id` as "the span that was active".** While tracing is on, an event emitted during an active span is stamped with that span's `trace_id` and `span_id`. That span is not necessarily `claude_code.tool`, as two examples show:

- A `tool_decision` event holds the IDs of `claude_code.tool.blocked_on_user`, the child span that covers the wait for a permission decision. This applies when the call is decided by a permission rule, the permission mode, an answer to a permission prompt in the terminal, or an Agent SDK `canUseTool` callback.
- A `tool_result` event in the main session, outside subagents and Code Mode, holds the IDs of `claude_code.interaction`, the root span for the turn.

In both cases a join on `span_id` reaches a different span from `claude_code.tool`, while a join on `tool_use_id` reaches the tool span itself.